A survey-analysis dashboard loads its Claude message batches asynchronously, but its spinner never stops: the callback sees each batch and never learns that the listing ended or failed.

The Anthropic Java SDK reports both outcomes during asynchronous auto-pagination, where `autoPager()` fetches successive pages. One route passes `subscribe` an `AsyncStreamResponse.Handler<>`:

```java
CompletableFuture<BatchListPageAsync> pageFuture = client.async().messages().batches().list();

pageFuture.thenAccept(page -> page.autoPager().subscribe(new AsyncStreamResponse.Handler<>() {
    @Override
    public void onNext(MessageBatch batch) {
        System.out.println(batch);
    }

    @Override
    public void onComplete(Optional<Throwable> error) {
        System.out.println(error.isPresent() ? "Something went wrong!" : "No more!");
    }
}));
```

Here `onNext` receives each item, and `onComplete` holds an error only on failure. The other route uses futures, with `error` non-null on failure:

```java
pageFuture.thenAccept(page -> page.autoPager()
    .subscribe(batch -> {
        System.out.println(batch);
    })
    .onCompleteFuture()
    .whenComplete((unused, error) -> {
        System.out.println(error != null ? "Something went wrong!" : "No more!");
    }));
```

Either completion callback is where the spinner gets hidden.